**Code review: a basket handle on an MCP server**

The pull request below, shown as pseudocode, moves a shopping-cart server for the Model Context Protocol (MCP) to the explicit state handles described in SEP-2567 (created 2026-03-11). A handle is an identifier that one tool returns and later tools accept.

```text
tool create_basket()
  description: "returns a basket_id"
  returns: cart_user42_2026-03-11

tool add_item(basket_id, ...)
  finds the basket by basket_id, with no other check

tool destroy_basket(basket_id)
  the only code path that frees a basket
```

**Comment 1: the lookup trusts possession.** A `basket_id` ends up in the user's chat log, where it could become an unauthenticated capability. If this server authenticates callers, the ID should be only a name, and every call should check `(id, auth_context)`. Google Doc IDs work this way: they sit in URLs and browser history, and an ACL controls access, not secrecy.

**Comment 2: the ID is predictable.** If the server runs without authentication, the handle is necessarily a bearer token. It should then come from a cryptographically secure random source with at least 128 bits of entropy, such as UUIDv4 or 22+ characters of URL-safe base64. It should never be derived from predictable inputs like a user name and date, and it needs a bounded lifetime, since whoever obtains it has access until it expires.

**Comment 3: cleanup depends on the model.** A model might forget `destroy_basket()`, and the state would leak. Add TTL-based expiry and state it in the description: "baskets expire after 24h idle".

**Comment 4: bad IDs will arrive.** Threading the handle through every relevant call is now the model's job, not the server's. SEP-2567 names two failure modes: a hallucinated, slightly wrong ID, and an ID that drops out of context during compaction. Please handle both cases in `add_item`.